A Claude Code cloud session has no device of its own, so when it sends a message into another of the same user's sessions that requires a trusted device, the server verifies something else: that the sending session also requires a trusted device. The acceptance of such a message is logged, without the message text, in the Compliance API feed at GET `/v1/compliance/activities`. The activity type to filter on is `ccr_cross_session_message_accepted`.